A create request, marked `"thread": {"type": "create"}`, is the way to change a fixed field of a message thread (beta) on the Claude Messages API. Fixed fields, including `model` and the set of `anthropic-beta` values, cannot take a new value inside a running thread. The application sends the full conversation from its own copy with the new value, under the `message-threads-2026-08-12` header, and this begins a new thread. Later turns continue from the `id` of that new response.